If you send `! claude mcp login "claude.ai Slack"` from claude.ai/code or the Claude app while controlling a local Claude Code session remotely, the line doesn't run in shell mode. Claude receives the whole thing as a message. That is how Remote Control treats any mobile or web input starting with an exclamation mark. Getting a connector's authorization link therefore takes a real terminal on the computer where the session lives, reached for example over SSH, since the mobile app and the web offer no way to run the login command.